**Q: There's a "Set by admin" label on Content capture in our Cowork monitoring settings now. What does it mean, and what applied before it appeared?**

The **Set by admin** badge tells you that your organization has a saved **Content capture** selection, the checkboxes that choose which content Cowork's OpenTelemetry events carry beyond metadata. It shows once a selection has been saved in **Organization settings > Data and privacy**.

While no selection is saved, the `otlpContentCapture` key decides alone for the Cowork sessions that follow it. That key is a managed configuration setting deployed to each device. Sessions running on the user's computer follow it, for example, while cloud sessions started on the web or in the mobile app don't. Monitoring itself requires a Team or Enterprise plan.